Wei, a backend developer, runs Code sessions in Claude Desktop with permission prompts bypassed so that long refactors finish unattended. One afternoon he asks Claude to put the release notes in the team's SharePoint folder and cancel the release meeting. The upload happens silently, but the cancellation waits for him.

The local Microsoft 365 connector works this way by design. In a Code session in bypass permissions mode, Claude Desktop 20.12914.0 or later calls every write tool (a tool that changes something in Microsoft 365) without asking, apart from eleven. The exceptions are `outlook_delete_event`, `outlook_respond_to_event`, `outlook_set_vacation`, and the eight send tools. `sharepoint_upload_file` isn't among them, while deleting an event is.

If Wei's administrator wants Claude to ask before every call to another tool, in every mode, the administrator sets that tool to `"ask"` in the connector entry's `toolPolicy`.